**Thread stream path and session stream path in Managed Agents**

`/v1/sessions/{session_id}/threads/{thread_id}/stream` delivers events for exactly one session thread in Claude Managed Agents (beta), and every thread in a session has one. It is distinct from `/v1/sessions/{session_id}/events/stream`, the session-level stream known as the primary thread. Connecting to the thread path does not replay events that occurred before the connection opened. When you need a thread's complete history, list the thread's events instead of relying on the stream.